Yusuf runs Claude Code with its shell commands sandboxed and asks it to fetch a package from a server he hasn't used before. On an older version, Claude assumed the server was off limits because it wasn't on a list, and never tried.

Claude Code 2.1.243 changed the prompt for the sandboxed Bash tool so that it no longer lists the allowed network hosts. The purpose is that Claude attempts requests instead of assuming unlisted hosts are blocked, and the user can approve new hosts.

With 2.1.243, Yusuf's request to an unlisted host is meant to be attempted rather than skipped in advance, and he gets the chance to approve that host.